**Comparison: a calculated sample size and a fallback sample size in the clinical-trial-protocol skill**

Step 4 of the clinical-trial-protocol skill, part of Anthropic's anthropics/life-sciences repository, can reach an enrollment figure in two ways.

| | Calculation succeeds | Calculation fails |
|---|---|---|
| Origin of the enrollment target | The sample size calculation | A pattern-based approach using similar trials found in Phase 1 |
| Failure message | None | "Warning: Sample size calculation could not be performed." |
| Biostatistician involvement | Required by the example DRAFT disclaimer | Also stated in the warning, which says the sample size requires biostatistician review and validation |

Protocol generation proceeds on both routes, so the content checks for the sections are the same. Section 8 needs all 9 subsections on adverse events and serious adverse events (AE/SAE), 8.3.1-8.3.9. Section 9 needs all 10 statistical subsections, 9.4.1-9.4.10. Section 10 has to include all operational subsections, and Section 11 has to list 30-60 references organized by category.

A successful calculation does not make the protocol final. The DRAFT disclaimer in the skill's example summary describes the document as preliminary. Besides biostatistician review and validation of sample size, it requires clinical expert review of all content and Institutional Review Board (IRB) approval before implementation. It further requires legal/compliance review and FDA Pre-Submission or IND/IDE feedback, where IND means Investigational New Drug and IDE means Investigational Device Exemption.